Zero rows from a filtered request do not necessarily mean zero spend. In the beta reports by project and project tag of the Usage and Cost Analytics API on Claude Platform (header `analytics-usage-cost-2026-08-24`), the request may have typed the value with different capitalization than the tag uses, and matching respects case. It may instead name a tag key that was never created in the organization, in which case any value given for that key finds no usage. Both mistakes sit in the project tag filter, so its value and key are what to check.